June 27, 2025 and July 22, 2026 are release dates that can be read directly from two Claude API beta names. The earlier one closes `context-management-2025-06-27`, and the later one closes `agent-memory-2026-07-22`, the beta header value that the Claude API requires on `/v1/memory_stores` endpoints. Both readings rest on the typical naming convention for experimental features, `feature-name-YYYY-MM-DD`, in which the trailing year, month and day state when the beta came out.